On the whiteboard at a library consortium is a design for a small service that would sign tokens, trade them for access, and hand the result to an interlibrary-loan agent. With workload authorization grants in Claude Managed Agents (beta, available by request), Anthropic does that work for MCP servers that support them.

The developer's part happens once: add a `wag` credential to a vault and register the issuer URL from the response with the MCP server's authorization server. From then on, Anthropic obtains an access token whenever the agent needs one:

1. A session calls the MCP server, and Anthropic signs a grant, a short-lived JSON Web Token (JWT) that identifies the agent and the consortium's organization.
2. Anthropic sends the grant to the server's authorization server and receives an access token.
3. Anthropic calls the MCP server with that token.